List Eligibility Lists is an endpoint in the beta User Profiles area of the Claude API. It returns the versions of one eligibility list, and the `policy` parameter names which list that is. Versions are ordered newest first, so the most recent version leads the results. Access is restricted: the caller has to be a platform that Anthropic has approved for this.

```
GET /v1/user_profiles/eligibility_lists
```